# Choosing Claude Desktop policy keys for Cowork (local mode)

Anthropic's sample Claude Desktop policy for Cowork (local mode) under the HIPAA configuration has four keys: `forceLoginOrgUUID` set to the organization ID, `isLocalDevMcpEnabled` and `isDesktopExtensionEnabled` set to `false`, and `otlpContentCapture` set to `[]`. Cowork (local mode) is Cowork running as a local session in Claude Desktop, and the policy is installed on each macOS or Windows computer by a device management tool. The sample is only a recommended place to begin. Your organization decides what its environment needs and confirms that the result meets those needs. The questions below cover the three keys that change what members can do.

**Should only your organization's members use Claude Desktop on these computers?** Set `forceLoginOrgUUID`. An Owner copies the ID from claude.ai/admin-settings/organization. Members are switched to your organization once they sign in. Everyone else lands on "This account is not approved by your enterprise admin" and can do nothing except log out.

**Should local MCP servers be off?** Set `isLocalDevMcpEnabled` to `false`, and members can no longer add them to chat or Cowork. Weigh two further effects first. Local MCP servers that come from plugins stop loading, even when your own organization distributes the plugin. Claude Desktop also skips the setup that connects it to the Claude in Chrome extension.

**Should desktop extensions be off?** Set `isDesktopExtensionEnabled` to `false`. This reaches backward as well as forward: extensions that are already installed stop loading, and members can't install new ones.